**I assumed the Gong integration in Claude Tag was an MCP server, or just the connector I'd add in my own claude.ai settings. Which one is it?**

Neither. The Gong connector for Claude Tag talks to Gong's HTTP API directly. It is not an MCP (Model Context Protocol) server, and it is separate from the personal connectors that an individual member adds to their own claude.ai account. An admin configures it for the organization under Organization settings > Claude Tag > Claude's connectors, using a Gong access key and secret. Since it makes plain HTTP API calls, pair it with the Gong plugin from Anthropic's plugin marketplace, which is what teaches Claude how to call that API.